# Two Meanings of "Broadcast" in the Zoom Video SDK Delegate for Windows

The word "broadcast" appears in two different groups of `IZoomVideoSDKDelegate`, the callback interface through which the Zoom Video SDK for Windows notifies an app of events. The Zoom plugin's delegate methods reference files one use under subsession events (a subsession is a breakout room) and the other under broadcast streaming events.

| | Broadcast message | Broadcast streaming |
|---|---|---|
| Group | Subsession (breakout room) events | Broadcast streaming events |
| Trigger | A broadcast message is received from the main session | A start, stop or get-status response is received, or a viewer's join status changes |
| Number of callbacks | One | Four |

The message callback is `onBroadcastMessageFromMainSession(const zchar_t* sMessage, const zchar_t* sUserName)`. It sits beside other breakout room methods such as `onSubSessionUsersUpdate(ISubSessionKit* pSubSessionKit)`, which is called when subsession users are updated.

Three of the streaming callbacks deliver responses, and each begins with a `bool bSuccess` parameter. The start response adds a `channelID`, the stop response has no further parameter, and the get-status response adds a `ZoomVideoSDKBroadcastControlStatus`. The fourth has no "Broadcast" in its name: `onStreamingJoinStatusChanged` is called when a viewer's join status changes.

```cpp
void onStartBroadcastResponse(bool bSuccess, const zchar_t* channelID) override {
    // start broadcast response received
}
void onStopBroadcastResponse(bool bSuccess) override {
    // stop broadcast response received
}
void onGetBroadcastControlStatus(bool bSuccess,
                                 ZoomVideoSDKBroadcastControlStatus status) override {
    // get broadcast status response received
}
void onStreamingJoinStatusChanged(ZoomVideoSDKStreamingJoinStatus status) override {
    // viewer's join status changed
}
```

Code that displays a message from the main session belongs in the subsession callback, and code that reacts to a start or stop broadcast response belongs in the streaming group.